When a tool call in the Claude API's beta Messages endpoint targets a member of a toolset, both the call and its result can state which toolset family is involved. The `tool_use` block names the member's own family, and the `tool_result` block answering it names the family of that paired call. Both use the same optional field, `toolset_name`. It accepts letters, digits, underscores and hyphens (`^[a-zA-Z0-9_-]+$`), with a minimum length of 1 and a maximum of 64.